**I've edited video for years, and my complaint about automatic vertical conversion is that it chops out the middle of the frame. Is Picsart Media Studio limited to a center crop?**

Going by its Claude marketplace listing, it isn't. Reframing videos is one of the uses named for Picsart Media Studio, and the sample prompt asks specifically for an alternative to the center crop: "Reframe this video to 9:16, following the speaker instead of center-cropping."

Center-cropping keeps the middle of the frame, whereas the sample request has the 9:16 frame follow the person speaking. The request is written in plain language, and the reframed video is an editable scene, so you can refine it and render it again.